**Question:** If I set `server_tool_results` to "all" on web fetch, any link that any server tool outputs becomes fetchable, correct?

**Answer:** Not quite. On the web fetch tool `web_fetch_20250910` in the Claude API beta Messages endpoint, the `server_tool_results` key inside `url_sources` selects which server tools' results contribute fetchable URLs. However, only `web_search` and `web_fetch` results ever contribute. Results from other server tools add no URLs, even under `{"type": "all"}`, so the real choice is among those two tools. This definition excludes URLs found in `web_fetch` results while `web_search` results still contribute:

```json
{
  "type": "web_fetch_20250910",
  "name": "web_fetch",
  "url_sources": {
    "server_tool_results": {
      "type": "except",
      "tools": [{"type": "tool_reference", "name": "web_fetch"}]
    }
  }
}
```